A junior analyst at a small research shop has been handed her first full company model. She has an income statement and a cash flow statement, and now she wonders how detailed the statement of assets and liabilities should be and how many years it should span.

The initiating-coverage skill, part of the equity-research plugin in Anthropic's anthropics/financial-services GitHub repository, gives a concrete target. Step 6 of Task 2 (Financial Modeling) tells Claude to build a full balance sheet with 35-45 line items. Its template runs across nine columns: four actual years, 2021A through 2024A, and five estimated years, 2025E through 2029E. The same nine columns appear in the skill's income statement and cash flow templates, so the three statements line up year by year. The repository describes such models as draft work product for review by a qualified professional.